**I'm sending `user.interrupt` to sessions after an unpause on self-hosted Claude Managed Agents. How do I know when a session is really done, so I can turn my apps back on?**

For each session, keep cycling (interrupt, wait a few seconds, read the status, list events newest first) until one of two conditions holds:

* The session is `idle`, and no `session.thread_status_running` event is more recent than your last interrupt.
* The session is `idle`, and its newest `session.status_idle` event has a `stop_reason.type` of `budget_reached`.

An `idle` status alone isn't enough, so look at the events too. Leave your applications and workers stopped until you have finished the final session, then start them again.